Worried that a long job would stall, a developer building a release notes generator added a timer that sends Claude "please continue" every minute.

The timer should be removed. The job runs in Claude Managed Agents (beta) as an outcome: a `user.define_outcome` event states the deliverable and rubric, and the harness loops through work, grading and revision. The agent already keeps working until the outcome is terminal, so "keep going" prompts should not be sent.

Steering is still allowed and is optional. If a product manager decides midway that breaking changes belong at the top, the app may send a `user.message` event to nudge the direction. Two states are exceptions that accept only settle events and return a 400: paused at the session budget (`budget_reached`) and waiting on the client (`stop_reason: requires_action`). With async tools, steering is usually accepted at `requires_action`.